**Group approval versus direct upstream submission for MCP proposals**

Whether a Model Context Protocol (MCP) proposal passes through a group approval stage depends on its sponsor. With a Working Group as sponsor, that stage applies; with the Core Maintainer group as sponsor, the proposal may go straight to upstream submission. Neither route avoids the seasonal window for Core Maintainer review, and on either route a named sponsor answers for the proposal's status and implementation duties. The arrangement comes from SEP-3398, the Release Cycle Updates process proposal accepted 2026-10-14.